**`compaction_unavailable` (Claude Messages API)**

`compaction_unavailable` is an error code in the Claude Messages API that comes with HTTP status 529. Compaction summarizes a conversation's content into a `compaction` block, and this code means the compaction could not be completed for a transient server reason. The recommended action is to retry the request. The `details` object has the type `CompactionUnavailableErrorDetails` and contains the code:

```json
{"error_code": "compaction_unavailable"}
```